**The `room_settings` scopes**

`room_settings` is the resource name in the two Zoom Rooms scopes that cover a room's settings, as listed in the granular OAuth scopes reference of the partner-built Zoom plugin (Anthropic's knowledge-work-plugins repository). The endpoint Get Zoom Room settings pairs it with the `read` action, and Update Zoom Room settings pairs it with `update`. Both endpoints are listed at the `admin` level and at the `master` level.

```text
zoom_rooms:read:room_settings:admin
zoom_rooms:read:room_settings:master
zoom_rooms:update:room_settings:admin
zoom_rooms:update:room_settings:master
```